Waiting either 325 seconds or roughly one minute for an error tool result is the cost of a missing setting on self-hosted workers in the Claude Managed Agents beta. The longer wait applies to Python and Go workers, and the shorter one to TypeScript workers. Both come from a backstop, the fallback limit that is the only thing left to fail a hung call to a wrapped MCP server. The missing setting is a timeout on the MCP client that the worker uses for that server.